**Keys get swapped all the time in our infrastructure. If I attach the wrong one to an EFS workspace, I just detach it, right?**

No. On Claude Platform, attaching a customer-managed key to an Enterprise Frontier Safeguards (EFS) workspace is permanent, so verify the key before you select it in the Claude Console or set `external_key_id` in the Admin API request. Using a key is optional.

The bucket has a lasting consequence of its own. After you attach it, no other Anthropic organization can use that bucket for customer-owned storage. If another organization of yours was counting on the same bucket, sort that out before attaching it.